Kwame packages Python software for his team and wants to confirm how closely some bundled third-party code matches its original release.

For the copy of httpx-aiohttp vendored (copied in) by the Anthropic SDK for Python, `src/anthropic/_vendor/httpx_aiohttp/NOTICE.md` records sha256 hashes of the upstream source archive (sdist) and of three files in it:

```
httpx_aiohttp-0.2.0.tar.gz  d4796b981f04734f1d1db9b4d9326ea16bc994f126460b93b69036262cd4a9d8
__init__.py   f1925ca049c372847b66b7842408ba7dd603751ccf07a3af97cc19e1f4a72aa5  (305 bytes)
client.py     c7f6cb750732322ef8bbc18ae129d74076e45b0245ebfb09ce2425d2b1461fa8  (1,805 bytes)
transport.py  d87ff5540bd66964700e29c1e69ca0c0cdef9780facf530c17050f22d564f93c  (7,109 bytes)
```

These hashes describe the files in the sdist. Anthropic PBC added a provenance header, a note of origin, to the top of each vendored file in 2026, so Kwame has to compare the content below that header. There, `__init__.py` and `client.py` are byte-identical to upstream, and `transport.py` differs only by the changes listed under Modifications.